# Workspaces and Headers: What Terraform Can Detect

Two arguments of `anthropic_telemetry_destination`, the OpenTelemetry destination resource in the Anthropic Terraform provider, differ in how much Terraform can observe. The `workspaces` argument says which workspaces the destination covers. The `headers_wo` argument holds request headers that the API sends with every delivery, typically the collector's authentication header such as `authorization`.

| | `workspaces` | `headers_wo` |
|---|---|---|
| Kind | Required attributes | Optional, sensitive, write-only map of strings |
| Plan output | Shows a workspace added or removed outside Terraform | Never shows the values |
| Prerequisite | On Claude Platform on AWS, the `ListAccountTelemetryDestinationWorkspaces` action to read the list | Terraform 1.11 or later to set it |
| Related setting | `lifecycle { ignore_changes = [workspaces] }` | `headers_wo_version` |

With the workspace list, Terraform notices outside edits and acts on them. The apply undoes an outside addition or removal, and this can start or stop that workspace's export. When the list is managed outside Terraform, the `ignore_changes` setting in the table is the documented remedy. On Claude Platform on AWS, detection depends on the `ListAccountTelemetryDestinationWorkspaces` action: lacking it, Terraform warns and misses changes to the list.

Headers work the opposite way. A write-only argument is kept out of Terraform state and plan output, and the API never returns the header values, so reads expose only `header_names`. Terraform therefore cannot tell when a value has changed. Sending a new value for a write-only argument requires changing its `_wo_version` companion as well, which for headers is `headers_wo_version`.